**What `anthropic/requiresUserInteraction` is for**

`anthropic/requiresUserInteraction` is a per-tool annotation in the `_meta` of an MCP server's `tools/list` entry that makes Claude Code require explicit approval. It is meant for tools where the permission prompt is itself the point. A consent step or an access-grant step fits, because auto-approval there would mean that no human ever agreed. The annotation covers only the tool that carries it, and the server's other tools keep their normal permission behavior.